# How thinking blocks travel to and from Claude Opus 5.6

A thinking block is the part of a Claude response that holds the model's reasoning. When an application replays a stored conversation through the Messages API, those blocks go back with the rest of the history. Whether the receiving model can use them depends on which model wrote them and which account produced them.

**Incoming reasoning.** Claude Opus 5.6 picks up reasoning written by Claude Opus 5.5, Claude Sonnet 5.6, Claude Haiku 5.5, and the earlier models in each of those classes. The rule is narrower for the Claude Fable and Claude Mythos models: only Claude Fable 5.2 and Claude Mythos 5.2 pass their reasoning on.

**Outgoing reasoning.** No other model can use reasoning that Claude Opus 5.6 wrote. This holds during a rollback to an older model and during a refusal fallback, which retries a declined request on another model. If the conversation later returns to Claude Opus 5.6, the model reads its own blocks again.

**The account boundary.** Blocks from Claude Opus 5.6 are usable only in the account that generated them or in a linked account. On the Claude API, an account means an organization. The API discards the blocks anywhere else, so a stored conversation should be replayed through the account where it began. An account team can be asked about linking a customer's own organizations.

**What the client does.** Across a model change, the client keeps sending the complete history. The API removes each thinking block that the current model can't read, and the removed blocks aren't billed.

Blocks that are readable do have a cost. On Claude Opus 5.6, thinking from earlier turns remains in context and is counted as input tokens. Claude Opus 4.1 strips that earlier thinking, so teams coming from it will see a difference.